# Code review: moving a metadata update to Claude Platform on AWS

A script updates the metadata of a work item (a unit of work in a self-hosted environment) through the beta Update Work Item endpoint. The version under review is correct for the Claude API:

```bash
curl https://api.anthropic.com/v1/environments/$ENVIRONMENT_ID/work/$WORK_ID \
    -H 'Content-Type: application/json' \
    -H 'anthropic-version: 2026-10-21' \
    -H 'anthropic-beta: managed-agents-2026-04-01' \
    -H "Authorization: Bearer $ANTHROPIC_API_KEY" \
    -d '{"metadata": {"foo": "string"}}'
```

**Comment 1: host and authentication.** The team now runs on Claude Platform on AWS, which uses its own credentials. The host becomes `aws-external-anthropic.$AWS_REGION.api.aws`, and SigV4 signing replaces the bearer API key:

```bash
curl https://aws-external-anthropic.$AWS_REGION.api.aws/v1/environments/$ENVIRONMENT_ID/work/$WORK_ID \
    -H 'Content-Type: application/json' \
    -H 'anthropic-version: 2026-10-21' \
    -H 'anthropic-beta: managed-agents-2026-04-01' \
    --aws-sigv4 "aws:amz:$AWS_REGION:aws-external-anthropic" \
    --user "$AWS_ACCESS_KEY_ID:$AWS_SECRET_ACCESS_KEY" \
    -H "x-amz-security-token: $AWS_SESSION_TOKEN" \
    -H "anthropic-workspace-id: $ANTHROPIC_AWS_WORKSPACE_ID" \
    -d '{"metadata": {"foo": "string"}}'
```

**Comment 2: headers.** The `anthropic-beta` value `managed-agents-2026-04-01` and the `anthropic-version` value `2026-10-21` carry over unchanged. Those two headers and `anthropic-workspace-id` are defined as optional for this endpoint, and the AWS request above sends all three, along with `x-amz-security-token`.

**Comment 3: error handling.** The script ignores failures. It should read `error.details.error_code` from the response body, where the endpoint reports `claude_code_key_creator_not_member`, `invalid_metadata` or `organization_on_hold`, each with HTTP status 400. General HTTP errors are possible too and need a fallback branch. For `invalid_metadata`, log the message, because it names every problem found, whether that is too many keys, an overlong key or value, or a reserved key.